**Getting Claude to read or build Miro boards**

Someone who wants a summary of an existing Miro board, or a new board built from nothing, can get either from Claude by connecting it to Miro. The integration for this is the Miro connector, found on the claude.com marketplace. Both sides of the job, reading and making, show up in its one-line tagline: "Access and create new content on Miro boards".